For data models with incremental and partitioned loading in the Rill business intelligence platform, the relevant skill in the Rill plugin from the Claude marketplace is rill-model. Questions about how a Rill project is structured and which development patterns it follows belong to a separate skill in the same plugin, rill-development.